Sessions, memory, and configuration that Terraform doesn't show (the plugin list, for example) don't move from one Claude Tag channel to another. Look at the old channel in claude.ai to see that configuration, and export the transcripts you need, which identify the channel by agent ID. Do both ahead of a channel replacement, the operation Terraform performs when `slack` changes on `anthropic_beta_claude_tag_slack_channel`. Only Claude Enterprise organizations can use this beta API.